A static design image can be the basis for something you click through. Claude Code accepts the image in any of three ways: paste, drag, or @-mention. Once the image is supplied, follow it with `here is a mockup. build a working prototype I can click through, matching the layout and states shown`. Among the copy-paste examples in the Claude Code prompt library, this one carries the title "Turn a mockup into a working prototype".